**Q: How much time should I set aside for rewriting prompts when we adopt Claude Sonnet 5.5? We're on Claude Sonnet 5, and I'm also wondering whether it can take over our hardest multi-stage jobs.**

Prompts that you wrote for Claude Sonnet 5 should perform well on Claude Sonnet 5.5 as they are, so a rewrite isn't the expected first step. The prompting patterns for Claude Sonnet 5 also remain a reasonable place to start when you write new ones. Effort settings are different, because the levels were recalibrated and need retesting on your evals.

For the hardest long-horizon work, meaning the most difficult tasks that run over many steps, an Opus model is a better choice than Claude Sonnet 5.5.